Paying about 1.5 times as much per task bought 2.4 more points (95% interval 1.0 to 3.8) in one of Anthropic's research-agent comparisons. The cheaper setting, at $1.13 USD per task and 57.2%, was Claude Sonnet 5.5 at `high` effort. The pricier one, at $1.68 USD and 59.6%, was Claude Opus 5.5 at `medium`. The result is limited to 44 DeepResearch Bench II tasks, those answered by all tested settings and graded in full by the judge.